At a community radio station, producers search the audio archive by asking Claude. The volunteer developer took a shortcut during setup: he attached the archive's tool server to the Docker network that Compose created for the connection's containers. He now asks whether he can update those containers without interrupting anyone.

With that layout, he can't. The no-gap Docker Compose change for an MCP tunnel in Claude Enterprise starts a second Compose project before stopping the first, and the second project gets a Docker network of its own. For that reason, one of the method's four required conditions is that your MCP servers don't use the first project's network.

His route is the standard deploy, with a gap. He edits `config/` and recreates the proxy and tunnel client together:

```bash
docker compose stop tunnel-client &&
  docker compose up -d --force-recreate mcp-proxy tunnel-client &&
  sleep 5 && docker compose logs mcp-proxy
```